Matter-close, a skill in the litigation-legal plugin of Anthropic's claude-for-legal repository, explains its purpose in terms of the value of outcomes. It describes a matter's outcome as "the single most valuable data point the portfolio generates", because the outcome calibrates the risk framework applied to future matters. Closing a matter therefore captures the outcome in structured form, so that the record is, in the skill's words, "useful, not just archived."